Three candidate setups survived testing for a museum audio-guide scriptwriter on the Claude API, and they don't all use the same Claude model. The developer's speed tweaks were all timed on the current model, and he plans to copy those savings onto the others by arithmetic.

Those copied figures would be guesses, because a change measured on one Claude model is only an estimate on another. A measured latency search, the staged weighing of many speed changes on an eval, tests directly. A configuration is one setting of model, effort and thinking. A combination is a set of other changes switched on together. Each combination runs on each configuration carried forward from the sweep, and all the results go in one table. With his three configurations, every combination runs three times, once on each, and the table shows measured numbers for every pairing.